**Availability of `GET /v1/organizations/academy/enrollments`**

The Admin API endpoint `GET /v1/organizations/academy/enrollments` lists Claude Academy course enrollments for Claude Enterprise organizations only. When the key's organization is of another type, the response is 400 `this endpoint is not supported for this organization type`, and switching to a key from a Claude Enterprise organization fixes it. One group is excluded entirely: organizations that have HIPAA readiness enabled. Their requests receive a 404, and that error has no solution because the endpoint isn't available to them.